**List Memory Stores (Amazon Bedrock) with curl**

List Memory Stores (Amazon Bedrock), a beta Claude API endpoint, can be called from a shell with curl. The command sets a version header and a beta header, signs the request with AWS SigV4, and passes the AWS key pair and session token from environment variables.

```bash
curl https://bedrock.$AWS_REGION.amazonaws.com/anthropic/v1/memory_stores \
    -H 'anthropic-version: 2026-10-21' \
    -H 'anthropic-beta: managed-agents-2026-04-01' \
    --aws-sigv4 "aws:amz:$AWS_REGION:bedrock" \
    --user "$AWS_ACCESS_KEY_ID:$AWS_SECRET_ACCESS_KEY" \
    -H "x-amz-security-token: $AWS_SESSION_TOKEN"
```